**Q: We deploy most of our Next.js projects serverless, so I assumed the Research Desk workshop app was meant for that too. Is it?**

No. The Research Desk app from anthropics/cwc-workshops is intentionally not aimed at serverless hosting. Its orchestrator, the server code that watches the head of research session and fans out analyst sessions on Claude Managed Agents, is a long-lived in-process watcher.

For a long-lived deployment, build and run it as a container:

```bash
docker build -t research-desk . && docker run --env-file .env -p 3100:3100 -v desk-data:/srv/research-desk/data research-desk
```

The command reads environment variables from `.env`, publishes port 3100, and mounts the `desk-data` volume at `/srv/research-desk/data`.